Custom headers and a webhook signing key set through the environment were not read by the Anthropic Go SDK v1 if a Claude API credential existed in the environment or in a profile on disk. Go SDK v2 removes that condition, and each client from `anthropic.NewClient` applies them. The two environment variables are `ANTHROPIC_CUSTOM_HEADERS` and `ANTHROPIC_WEBHOOK_SIGNING_KEY`.